Content handled through the Files API or the Message Batches API sits on `api.anthropic.com`, yet human views of it by Anthropic personnel are outside the scope of `anthropic_access` events. Zero data retention (ZDR) excludes these two APIs in the same way. Work done in the Claude Console's Playground is also out of scope. All three are uncovered surfaces for Access Transparency, Claude Platform's audit record of human access delivered through the Compliance API.